**Code review: a script that writes default Claude Code managed settings**

A teammate at a Claude Enterprise organization submitted this curl call for the beta Claude Code Managed Settings API:

```bash
curl https://api.anthropic.com/v1/organizations/claude_code/managed_settings/rbac_group_default \
    -H 'Content-Type: application/json' \
    -H 'anthropic-version: 2026-10-21' \
    -H "Authorization: Bearer $ANTHROPIC_API_KEY" \
    -d '{"settings": {"permissions": {"deny": ["Read(./.env)"]}}}'
```

The body is fine: it makes the RBAC group default deny reading `./.env`. The headers need work. The author kept `anthropic-version`, which is optional on this endpoint, and dropped `anthropic-beta`, which is mandatory. Without it the endpoint answers `404`. The corrected call is:

```bash
curl https://api.anthropic.com/v1/organizations/claude_code/managed_settings/rbac_group_default \
    -H 'Content-Type: application/json' \
    -H 'anthropic-version: 2026-10-21' \
    -H 'anthropic-beta: ce-claude-code-managed-settings-2026-10-06' \
    -H "Authorization: Bearer $ANTHROPIC_API_KEY" \
    -d '{"settings": {"permissions": {"deny": ["Read(./.env)"]}}}'
```

Further review comments:

- Confirm that `ANTHROPIC_API_KEY` holds an organization-level Admin API key scoped with `write:claude_code_managed_settings`, the credential this endpoint accepts.
- The script gives up on any failure. A `503` deserves a retry: the write might already have applied, and repeating it is safe.
- The script prints only the HTTP status. It should also log `error.details.error_code` from the response body, where the endpoint places its specific codes, while still handling the general Claude API HTTP errors.